**We planned to run a few unrelated containers on the same Docker network as our Claude Enterprise MCP tunnel. The proxy checks who's calling, so that's harmless, yes?**

No, the proxy makes no such check. `mcp-proxy`, the tunnel stack's proxy, doesn't authenticate its caller. Any process that can reach it can reach your MCP servers, and that includes a container that shares its network.

In a Docker Compose deployment, three measures keep other processes away from the proxy:

* Keep other containers off the Docker network that Compose creates, so run your unrelated containers elsewhere.
* Leave `ports` entries out of the Compose file entirely.
* Limit who can run processes on the host.